**Total beginner here. What exactly do I paste into my terminal to see my organization's user profiles on the Claude API?**

With your API key stored in the environment variable `ANTHROPIC_API_KEY`, run this curl command:

```bash
curl https://api.anthropic.com/v1/user_profiles \
    -H 'anthropic-version: 2026-10-21' \
    -H "Authorization: Bearer $ANTHROPIC_API_KEY"
```

The URL is the List User Profiles endpoint on `api.anthropic.com`. The first `-H` line sends the `anthropic-version` header with the value `2026-10-21`, and the second sends your key as a bearer token in the `Authorization` header. No query parameters are needed for a first look: you get the first page, newest profiles first, with up to 20 profiles.